Token refresh for `mcp_oauth` credentials is part of credential re-resolution in Claude Managed Agents (beta), the periodic process that keeps vault credentials up to date. An `mcp_oauth` credential stores OAuth tokens for an MCP server, and when re-resolution finds its access token expired, it refreshes the token. The refresh can fail because the refresh token is invalid or because the OAuth server returns an irrecoverable error. In either case the platform emits `vault_credential.refresh_failed`, which you receive by subscribing to webhooks.